**Designing in any Claude conversation, and where slide decks begin**

As of September 2026, a person on a paid Claude plan can do design work inside any conversation with Claude, including in Claude Code and the Artifacts tab. Anthropic stated this in an update and marked the capability as being in beta. The product that works in those places is Claude Design. For someone making a slide deck, the update pointed to a separate starting point named Claude Slides.